Whether Claude should stop and ask before touching a file depends on what you value in the session. For a check before each file edit and before commands run, the Claude desktop app's Code tab has a permission mode called Manual. For quicker iteration, with file edits accepted automatically and reviewable afterward in the diff view, the matching Claude Code Desktop permission mode is Accept edits.